# How to set up the app shell for the Zoom plugin's S2S OAuth with Redis example

These steps follow the Server-to-Server (S2S) OAuth example with Redis caching in the oauth skill of the Zoom plugin, a partner-built Claude plugin in Anthropic's knowledge-work-plugins repository.

**Step 1. Install the Node.js packages.**

```bash
npm install express redis axios query-string dotenv
```

**Step 2. Create the Redis client in `configs/redis.js`.** The client reads `REDIS_URL` from the environment and otherwise falls back to a placeholder URL on port 6379. It logs the `error` and `connect` events, and the file exports it for other modules.

```javascript
const redis = require('redis');

const client = redis.createClient({
  url: process.env.REDIS_URL || 'redis://YOUR_REDIS_HOST:6379'
});

client.on('error', (err) => console.error('Redis error:', err));
client.on('connect', () => console.log('Connected to Redis'));

module.exports = client;
```

**Step 3. Write `index.js`.** Load `dotenv`, call `redis.connect()` at startup, add `express.json()`, and listen on `process.env.PORT`, or 8080 when it is unset. Place `tokenCheck`, the middleware that supplies the Zoom access token, in front of both routers:

```javascript
app.use('/api/users', tokenCheck, require('./routes/api/users'));
app.use('/api/meetings', tokenCheck, require('./routes/api/meetings'));
```

**Step 4. Add graceful shutdown.** A `cleanup` function, registered for both `SIGTERM` and `SIGINT`, removes the cached token first. It then closes the server, quits Redis and exits the process. Here `server` is the value returned by `app.listen`.

```javascript
const cleanup = async () => {
  console.log('Shutting down gracefully...');
  await redis.del('access_token'); // Clear cached token
  server.close(() => {
    redis.quit(() => process.exit());
  });
};

process.on('SIGTERM', cleanup);
process.on('SIGINT', cleanup);
```